Running Claude Code with `-p` in a folder you have never trusted doesn't guarantee that hooks from that project stay inactive. Hooks that a project skill declares in its frontmatter can run in that situation. They do so because Claude Code applies to them the rule it uses for hooks in settings files, not the stricter one for project subagents. The rule in question is the workspace trust rule.